**Q: The Zoom Meeting SDK for Windows comes with a pile of DLLs. Which ones relate to video, and what are files like `mkldnn.dll` for?**

The partner-built Zoom plugin in the anthropics/knowledge-work-plugins repository sorts the DLLs relevant to Custom UI into three groups:

- `zVideoUI.dll`, `zVideoApp.dll` and `zVideoAppFrame.dll` handle core video rendering.
- `avcodec_zm-59.dll`, `avutil_zm-57.dll` and `swscale_zm-6.dll` are FFmpeg decoders.
- `clDNN64.dll` and `mkldnn.dll` are Intel DNN libraries for AI features such as background blur.

The file you mentioned, `mkldnn.dll`, belongs to the last group alongside `clDNN64.dll`, so it supports AI features rather than the core rendering. The three files whose names begin with `zVideo` are the rendering group, and the three with `_zm` in their names are the decoding group.